**Q: I'm pretty new to MCP and a bit nervous about the config. Someone told me Claude can walk me through installing the Managed Agents TypeScript MCP server. Is that true?**

That's correct. The `managed-agents/mcp-server-typescript` quickstart in anthropics/claude-quickstarts has a guided setup made of three commands:

```bash
cd managed-agents/mcp-server-typescript
bun install
claude "walk me through setting this up"
```

Claude reads `skill.md`, a file in the quickstart that covers the mental model, setup for both clients, gotchas and debugging, and drives the rest. It asks which client you are targeting (Claude Desktop or Claude Code on one path, claude.ai on the other) and follows that path. You need Bun, the `ant` CLI 2.0 or later, and Anthropic authentication.